**A plugin rewords its tool at turn 20**

A plugin update can give a tool new text while conversations that use it are still open. Sending that text in place of the old `tools` entry edits something already sent, which invalidates thinking blocks on Claude models with preserved thinking, such as Sonnet 5.5 and later. One remedy is to keep replaying the text the conversation began with until it ends: out of date, but valid. That is the recommended route unless the application can send the new definition by value, which takes the `inline-tools-2026-09-15` beta.